A data engineer has already written a thorough project file for her AI coding assistant and asks what else would improve her daily sessions. Anthropic's guide "Using CLAUDE.md files: Customizing Claude Code for your codebase" (November 25, 2025) names three techniques beyond configuring CLAUDE.md, the file of persistent project context.

The first is keeping context fresh by running `/clear` between distinct tasks, which resets the context window but keeps the CLAUDE.md configuration. The second is using subagents, which hold isolated context, for distinct phases of work, such as a security review after implementation. The third is creating custom slash commands, markdown files in `.claude/commands/` that store prompts she would otherwise retype.